Amara, an academic advisor, charted a student survey CSV in the Claude app and saw that attendance tracks GPA closely. She has a doubt: perhaps the students who show up are simply the ones who study most, and attendance adds little of its own.

Claude can test this within the same conversation. After opening the scatter plot for the pair, Amara asks Claude to split it by a third variable, which shows whether the relationship holds within a group:

```
Split the attendance-GPA relationship by study hours. For students in the top quartile of study time, does attendance still predict GPA?
```

The top quartile here is the quarter of students who study the most. A follow-up like this matters because a striking correlation can be real, a confound or a quirk of the sample, and the original chart makes all three look the same. Amara decides what holds up.